**Matching every use of a tool**

Many Claude Code permission rules narrow a tool with a specifier in parentheses, following the form `ToolName(specifier)`. To catch every use of a tool instead, drop the parentheses and give just the name, for example `ExitPlanMode` or `ShareOnboardingGuide`. Web searching follows this pattern too, since its rule format has no specifier. The entry `WebSearch` in an allow or deny rule applies to the entire tool.